Sofia is writing the display code for a research helper at a small architecture studio. Some material arrives as raw text notes, some as PDF brochures, and some as content that the team has structured itself. She wrote one function that expects every reference to carry page numbers, and she wonders whether it will cover everything.

It will not. The citations feature of the Claude API, supported on all current Claude models, accepts three document types, and the type of citation returned depends on the type of document being cited:

- A plain text document gives the char location format.
- A PDF document gives the page location format.
- A custom content document gives the content block location format.

Sofia should branch on each citation's `type` field. Her text notes come back as `char_location`, and only `page_location` citations from the brochures call for reading `start_page_number` and `end_page_number`.